**Q: I always assumed the only way to stop Claude from searching online was flipping the switch in the menu. But I can't find a switch at all now. Am I stuck with searches?**

You aren't, because the toggle isn't the only control. You can instruct Claude in your prompt not to use web search, for example by writing "Don't use web search for this question." That option matters if you have the new Claude experience, which has no web search toggle and in which Claude searches the web when it helps. If your Claude app does show the toggle, you can also click the "+" button in the lower left corner of the chat window and click "Web search" so the checkmark disappears.